Members of Team and Enterprise organizations on claude.ai typically cannot add a connector by URL themselves, since that is usually reserved for org admins, according to Anthropic's `mcp-server-typescript` quickstart for Claude Managed Agents. Individual users see a curated directory with no URL field. After an admin enters the URL and token a single time in org settings, each member finds the connector in their list and can enable it. The quickstart's values, entered under Settings → Connectors → Add custom connector, are `https://<your-deploy>/mcp` and a Bearer token equal to `MANAGED_AGENTS_MCP_TOKEN`.